**If the probe's JSON is shareable, the same goes for `prefix_diff.py`, yes?**

No, the two differ. `prefix_diff.py` compares consecutive captured Claude API requests to find the history edits that break preserved thinking on models such as Claude Haiku 5.5. Its attribution lines, which name the place that changed, quote the changed content:

```text
messages[2] (user) content[1] (text) removed: {"text":"<reminder>Answer in one sentenc...
```

The quoted text comes straight from the captured requests, so the script's output is not safe to share. The `--json` output of the replay probe `drop_block_probe.py` has no message content, and it can be shared once you have searched it for part of your key or token.